**Design note: an interface over Claude Tag bundle calls in Go**

Our admin tool wraps the beta service `client.Beta.Organization.ClaudeTag.Bundles` of the Anthropic Go SDK (anthropic-sdk-go). A Claude Tag bundle is an organization resource identified by a bundle ID. We considered one shared `Get`/`Update`/`Delete` interface for its credentials, domains, targets and repositories, and rejected it for these reasons.

**Deletion results have separate types.** `Credentials.Get` and `Credentials.Update` return `*anthropic.BetaClaudeTagBundleCredential`, but `Credentials.Delete` returns `*anthropic.BetaClaudeTagDeletedBundleCredential`. For domains, `Get` and `Update` yield `*anthropic.BetaClaudeTagBundleDomain` and `Delete` yields `*anthropic.BetaClaudeTagDeletedBundleDomain`. `Targets.Get` gives `*anthropic.BetaClaudeTagBundleTargetUnion` and `Targets.Delete` gives `*anthropic.BetaClaudeTagDeletedBundleTarget`.

**The string argument means something different in each.** Under `/v1/organizations/claude_tag/bundles/{bundle_id}`, the routes are:

| Service | ID argument | Path | Verbs |
|---|---|---|---|
| `Credentials` | `credentialID` | `/credentials/{credential_id}` | `Get` GET, `Update` POST, `Delete` DELETE |
| `Domains` | `domainID` | `/domains/{domain_id}` | `Get` GET, `Update` POST, `Delete` DELETE |
| `Targets` | `targetID` | `/targets/{target_id}` | `Get` GET, `Delete` DELETE |
| `Repositories` | `bundleID` | `/repositories` | `Get` GET, `Update` POST |

**Repositories don't fit a per-item model.** `Repositories` has only `Get` and `Update`, addressed by the bundle's own ID. They take `anthropic.BetaOrganizationClaudeTagBundleRepositoryGetParams` and `anthropic.BetaOrganizationClaudeTagBundleRepositoryUpdateParams` respectively, and both return `*anthropic.BetaClaudeTagBundleRepositories`.

**Decision.** The tool defines one small wrapper per sub-resource, keeps the SDK's argument names, and returns the SDK's own result types.